**`--help` first: bundled scripts in the webapp-testing skill**

The `--help` flag is the first thing Anthropic's webapp-testing skill tells Claude to use with any bundled script, so that Claude sees the usage before anything else. The scripts are meant to be called directly as black boxes. Claude is told not to read their source code until it has tried running a script and found that a customized solution is absolutely necessary. The skill's stated reason is that these scripts can be very large and would pollute the context window.

```bash
python scripts/with_server.py --help
```